Claude Opus 5.5 stands alone in having complete platform coverage for per-message effort, the Messages API beta that changes the effort level partway through a conversation. It appears in the supported list for the Claude API, both forms of Claude Models on Google Cloud, both Microsoft Foundry hostings, Amazon Bedrock, Amazon Bedrock (`bedrock-runtime`) and Claude Platform on AWS. Each of the other nine supported models is missing from at least one of those lists.